**Q: What columns go in the round-by-round table for a Claude app eval hill-climb report?**

Each row covers one round of the hill-climb, meaning one cycle of changing the Claude-powered app and re-running the fixed eval. Include these columns:

- the round
- a one-line description of the change
- train score (cases you read while iterating)
- test score (held-out cases)
- the guardrail columns, each with its ratio to baseline

Then be selective about emphasis. Flag only the deltas that clear noise, and suppress or grey out the ones that don't. A reader scanning the table should land on what actually moved without having to work out which small differences mean anything.